**Must I replay a refused Ruby SDK call in cURL to see the response?**

Q: When an Enterprise Frontier Safeguards customer-owned storage call fails in our Ruby script, I've been rebuilding it in cURL to inspect the body. Is there a shorter route?

A: Read the error that the SDK already gave you. If the Admin API refuses a customer-owned storage request for Enterprise Frontier Safeguards (EFS, in beta), the Ruby SDK call fails with an error whose text contains the whole response body. Print or log that text and look for `error.details.error_code`. The Python, TypeScript, C#, Go, Java, and PHP SDKs put the body in the error text too. Rust is the exception: its error text doesn't hold the body, so you call `error_code()` on the API error there.